**Repeated phrases in resumed Claude replies**

A repeated phrase is a possible flaw in resumed text, the continuation that Claude streams after an app sends back the text saved from an interrupted Messages API reply. On Claude 4.6 and later models, where this text-only method works, the continuation can sometimes say a phrase over again. For that reason the resume logic is worth testing with the kinds of questions that the app's users ask.